**Q: Who moves our chat history from the Claude for Government web app to Claude Desktop? IT in bulk?**

Each person moves their own. The tool is the Claude for Government Web import, which copies a user's own conversations and projects from the retired web app into Claude Desktop. Every user runs it themselves, after signing in with their work account and once their Claude Desktop is up to date.

Administrators can't export users' web app conversations for them, so have people import before they leave your agency. The import also isn't a complete record. It leaves out data such as files that a user added to a colleague's project.